**Where batch and transaction Bundles are compared in Claude for Healthcare**

Developers who need to know how a FHIR batch Bundle differs from a transaction Bundle can find the comparison in a file called `references/bundles.md`. That file belongs to a skill whose wider job is helping build FHIR APIs, with coverage of R4 resources, SMART authorization and endpoint patterns. The skill is `fhir-developer`, shipped inside Anthropic's Claude for Healthcare plugin from the anthropics/healthcare repository on GitHub. Anthropic provides the plugin as-is for evaluation against test or sandbox systems.

```
plugins/healthcare/skills/fhir-developer/references/bundles.md
```